**Q: Our design team has used Phosphor and Lucide for ages, and I'd rather not switch everything over. I think I read that the Streamline Icons plugin for Claude can pull from those too, not just Streamline's own library. Did I get that right?**

Yes. Besides Streamline's own icons, illustrations, elements and emojis, the Streamline Icons plugin can insert assets from open-source sets. Its listing in the Claude marketplace on claude.com names four of them: Lucide, Heroicons, Phosphor and Font Awesome, so both of your team's sets are included. The listing introduces those names with the phrase "open-source sets like", which presents them as examples. The plugin is made by Streamline.